Repeated timings of a job-board résumé feedback feature scatter widely, and the new version of its Claude API call lands only slightly ahead of the old one. The engineer feels pressure to report some improvement at the next team meeting.

An honest null finding is an accepted outcome in the claude-api skill's `/claude-api latency-optimize` workflow. When the difference between the current setup and the change falls inside the noise, the ordinary spread between measurements, the correct report is "can't tell". When the investigation finds nothing worth adopting, the correct report is "no changes recommended". Both count as results. Since the small lead here sits within that spread, the engineer tells the team "can't tell" and does not call the change a win.